An editor at a consulting firm reviews drafts from a dozen writers and wants a repeatable way to judge whether each one is on-brand, without forcing every trait into a two-line email. The brand-voice-enforcement skill in Brand Voice, Tribe AI's plugin for Claude Cowork, gives Claude a four-step check based on the brand's "We Are / We Are Not" table, which pairs each trait with a boundary. For every piece, Claude checks whether the content reflects each "We Are" attribute, then whether it avoids crossing each "We Are Not" boundary. If a boundary is crossed, the specific passage is revised. If an attribute is missing, Claude looks for a natural place to express it. The skill adds that not every attribute needs to appear in every piece, and says to prioritize the 2-3 most relevant to the content type and audience.